Three ICH guidelines have to be addressed when Claude records investigational new drug application (IND) requirements for a drug or biologic: E6 on good clinical practice (GCP), E9 on statistics and E10 on the control group. Alongside that compliance note, Claude writes down the relevant CFR citations (21 CFR 312 for IND), a plan to mitigate clinical hold risk, and a submission strategy that covers Type A/B/C meeting needs. The checklist is in Step 2B.4 of the clinical-trial-protocol skill, in Anthropic's anthropics/healthcare GitHub repository.